**Q: I assumed the Modal webhook in claude-quickstarts guarantees each delivery is processed only once. True?**

That is mistaken: its deduplication is best effort. In the Modal self-hosted sandbox demo in Anthropic's claude-quickstarts repository, the webhook app `modal_sandbox_webhook.py` deduplicates deliveries on the event ID. It keeps those IDs in the container's memory and tracks two states separately, "handled" and "in flight".

The weakness is where the record lives. Modal may serve a retried delivery from another container, which does not share the first container's memory. The demo does not rely on this check, since claiming a work item is atomic on the server and a session's Modal Sandbox is get-or-create, meaning a live one is reused.